**`gateway_auth_header` in the Claude for M365 manifest**

`gateway_auth_header` is a manifest setting for the Claude for M365 Office add-ins that selects the header carrying the LLM gateway's authorization token. The add-in can use either `x-api-key` or `Authorization`, and `x-api-key` is the default. This setting switches the token to `Authorization: Bearer`:

```
gateway_auth_header: authorization
```

After the switch, the gateway's CORS preflight response must list `authorization` explicitly in `Access-Control-Allow-Headers`, since the `*` wildcard does not cover it.